**Whether replacing a secret changes a Claude Tag credential's `id`**

A Claude Tag credential's `id` changes when a person types a replacement secret into claude.ai. The Activity Feed logs that as `ccr_agent_proxy_credential_rotated`, with the new ID in `credential_id` and the old one in `previous_credential_id`. Sending the replacement through the Claude Tag API leaves the `id` as it was, and the feed logs `ccr_agent_proxy_credential_updated` instead. That API is in beta and offered only to Claude Enterprise organizations.